**Q: Am I right that the employment-legal investigation memo puts the executive summary up front even though it gets drafted at the end?**

Yes. The memo template in the internal-investigation skill, part of the employment-legal plugin in Anthropic's claude-for-legal repository, says of the Executive Summary: "Written last but appears first." It runs 2-3 paragraphs and covers four things. It states the allegation in plain terms, summarizes the investigation's scope and methodology, gives the key findings in bullet form, and sets out the recommended actions. The findings use the labels Sustained, Not Sustained or Inconclusive, the same three that appear in the memo's Conclusions table.